**Q: What can Claude actually do with Skills?**

Anthropic's Claude Skills Cookbook names four uses for Skills, which it describes as packages of instructions, executable code and resources that Claude discovers and loads dynamically. First, Claude can create professional documents in Excel, PowerPoint, PDF and Word formats. Second, it can perform complex data analysis and visualization. Third, it can apply company-specific workflows and branding. Fourth, it can automate business processes with domain expertise. The cookbook lives in the `skills/` folder of the anthropics/claude-cookbooks GitHub repository, and its notebooks work through examples of these uses, from a first spreadsheet to a company brand guidelines skill.